**I uploaded our support exports to Claude last month. It's working from current data, right?**

No. An uploaded file gives Claude a snapshot of your data at one moment, and that snapshot goes stale as new interviews, tickets and feedback arrive. To keep things current, add connectors, which let Claude pull data directly from the tools where it lives. Examples include Google Drive for customer interviews, Zendesk for support tickets and Intercom for feedback. With those connected, work such as customer personas reflects current information, and you no longer need to export and upload files by hand each time.